After two days of experiments, a crossword-clue generator on the Claude API runs at nearly the same speed as before. One variant is ahead by a sliver that flips direction between repeats, and the developer feels pressure to present it as progress.

The ground rules of `/claude-api latency-optimize` accept an ending with no win. When the difference between the current setup and a change falls inside the noise, meaning the ordinary scatter among timings, the report says "can't tell". When the work turns up nothing worth applying, the report says "no changes recommended". Both count as results.

For the clue generator, the sliver is reported as "can't tell". If the other variants also failed to show a shorter wait with quality intact, the overall finding is "no changes recommended".